**The `customize` skill in the law-student plugin**

Anthropic's claude-for-legal GitHub repository contains a law-student plugin, a set of study skills calibrated to one student's classes, bar jurisdiction and learning style. Those details live in a study profile that the plugin first builds through a setup conversation called the cold-start interview. The `customize` skill, invoked as `/law-student:customize`, exists for later edits. It guides the student through changing one thing in the profile without repeating the whole interview and without hand-editing YAML. An optional argument can name a section of the profile or describe the desired change.

The skill is meant for moments when the user says "change my [thing]", "add a class", "update my profile", "new semester" or "customize". It can adjust current classes, learning style, outline preferences, bar prep subjects, seed materials or study session cadence.

Its instructions give Claude five steps:

1. Read the config at `~/.claude/plugins/config/claude-for-legal/law-student/CLAUDE.md`.
2. Show the customizable map, which is the profile in groups with a one-line summary of each current value.
3. Ask what the user wants to change.
4. Make the change.
5. Close by saying that the next output will reflect the change and that the command can be run anytime.

The first step doubles as a check. If the config file does not exist, or if it still contains `[PLACEHOLDER]` values, Claude is told to say:

> You haven't run setup yet. Run `/law-student:cold-start-interview` first — customize is for adjusting a profile you already have.